Removal (`DELETE /v1/organizations/users/{user_id}` in the Admin API) keeps a person out of a Claude Enterprise organization, with one caveat: if their identity provider account stays active, automatic provisioning can add them back at their next sign-in. Organizations that require single sign-on have a second option, disabling the account in the identity provider, which stops new sign-ins but leaves the person in the member list. Where the identity provider manages membership, removal is possible only there.